New design system is the command that starts a design system, the reusable brand record that Claude builds from. It appears in two places. In the message box of any conversation, open the + menu, choose Design system, then New design system. In Settings > Design systems it is a button, on a page that also lists the design systems the person can use. The feature is in beta on Pro, Max, Ultra, Team and Enterprise plans and unavailable on Free.